**Rewriting an NCR without losing its 8D data**

When the same nonconformance report (NCR) is written up twice, its Quality Register entry should neither be duplicated nor lose the 8D fields that the `root-cause-capa` skill added. To prevent both, any row already stored is read before anything is written, and fields belonging to other skills are carried into the new version. The update then runs in order: `set` for the row, `list` for the collection, a computation of the register in code, and publishing. Claude for Manufacturing's `ncr-writeup` skill sums up this behavior as "One NCR, one row."